**Same schema in two languages: how do I carry field explanations across?**

*We're moving a Claude structured outputs model from Ruby to PHP. I looked for `doc:` on the PHP side and can't see where it fits.*

Each SDK spells the description its own way. In the Claude Ruby SDK, it is the `doc:` keyword on the field declaration:

```ruby
optional :reason, String, doc: "why is this number mathematically significant?"
```

The Claude PHP SDK takes it as the `description` argument of the `#[Constrained]` attribute, written above the property:

```php
#[Constrained(description: 'Age in years')]
public int $age;
```

For the port, move the text of every Ruby `doc:` into a PHP `description:` argument. The PHP `description` is sent in the schema, so the API receives it along with the field. The attribute is imported with `use Anthropic\Lib\Attributes\Constrained;`.